`option_value` is the option valuation tool on LSEG's LFA MCP Server. It supports four option types: vanilla, barrier, binary and Asian. For each valuation it returns the premium, risk metrics and the full Greeks, the option's price sensitivities: delta, gamma, vega, theta and rho. A companion tool, `option_template_list`, lists the option templates that are available for pricing.